An account executive opens a session and types a prospecting request straight away, with no introduction. He covers one territory and is curious what Claude is meant to do before it starts looking for leads.

Under the partner-built Common Room plugin in Anthropic's knowledge-work-plugins repository, the first step is to fetch `Me`, the Common Room object that stands for the signed-in user. The plugin's `Me` context guide states the rule directly: "Always fetch `Me` before running account research, prospecting, or any workflow that should be scoped to the user's territory." The rule names account research and prospecting and extends to every other workflow tied to territory. `Me` carries the user's profile and segments, which is the information Claude needs to keep results inside the right boundaries.